Old versions stay longer, and so do some objects. These are the exceptions to Anthropic's cleanup of encrypted prompts, responses, and model reasoning in a customer's Amazon S3 bucket on Claude Platform. The general rule is that Anthropic deletes an object when all of its contents have passed the retention period, which runs up to 28 days from the request. The data in question is Sealed Safety Data, written by Enterprise Frontier Safeguards (EFS), which is in beta.